When a problem comes back because its earlier fix did not hold, Claude for Manufacturing marks that on the affected row of its nonconformance dashboard. Supplier-caused problems are marked there too, but only with a flag: under the plugin's `command-center.md`, the supplier signal belongs on a separate Supply Chain page and remains there. Both markers appear on the Quality Register as its recurrence and supplier-caused flags.